**Offering documents that nobody has to "run"**

At a regional museum, archivist Helen Okafor has asked a colleague to make the collection's cataloguing guides available in Claude conversations. No action needs performing. The guides just need to sit somewhere the application can find them and bring them in.

In the Model Context Protocol (MCP), this is what a resource is for. A resource is data identified by a URI, such as `config://app/settings`. It differs from a tool in how it is used: a tool is *called*, whereas a resource is *read*. The host application browses the resources a server makes available and decides which ones to load into context.

So Helen's colleague gives each guide a URI and exposes it as a resource, and the host chooses which guides to load. Anthropic's `build-mcp-server` skill describes resources this way in its `resources-and-prompts.md` reference.